**`setup.skip: false`**

`setup.skip: false` is the first of three moves for rerunning setup on an Argo CD install of a Claude Enterprise MCP tunnel. The second is a full sync; after a failed sync, start it as the fix "An Argo CD sync fails at setup" describes. The third applies only with your own certificate authority (CA): return `setup.skip` to `true`. Keep the `mcp-tunnel` Secret throughout, since it can hold a CA already on the tunnel. Research preview tunnels need release 3.0.0 or later.